Code with Claude Tokyo is the Tokyo event in Code with Claude, Anthropic's series of developer events. Anthropic scheduled it for 10 June 2026. The event page invited developers to "a day of hands-on workshops, live demos of new capabilities, and conversations with the teams behind Claude," and the Tokyo date was also among those announced for livestreaming.